Scheduled task session transcripts stay retrievable through the Compliance API only while their sessions exist, and a user controls that. The user is free to delete the task at any time, which deletes the sessions started by its runs, with no recovery through the API. For that reason, a Claude Enterprise organization should export the transcripts that it must keep on a regular schedule. A transcript here is the sequence of user prompts, assistant responses, and tool calls and results in one session.